An Anthropic API key has to stay secure, yet a Ruby Model Context Protocol (MCP) client needs it to call Claude. The MCP client tutorial for Ruby handles both needs with a local file that Git is told to ignore. After obtaining a key from the Claude Console, write it to the file with `echo "ANTHROPIC_API_KEY=your-api-key-goes-here" > .env`, substituting the actual key. Then append the file's name to the ignore list with `echo ".env" >> .gitignore`. The variable that carries the key is `ANTHROPIC_API_KEY`, and the file is `.env`.